# Worked example: a first morning with Claude for Outlook

Priya, a consultant on a Team plan, opens the Claude for Outlook add-in for the first time and meets three obstacles.

**The pane does not load.** It shows "Claude couldn't load Office's add-in library". This message means her network may be blocking `appsforoffice.microsoft.com`. She asks her IT administrator to allow that address, and afterwards she reopens the pane.

**The setup screen says "Connect your mailbox".** Claude relies on the mailbox for search, triage, and calendar, and it has not connected yet. Priya selects "Connect mailbox" and follows the steps from Microsoft. Microsoft tells her that an admin must approve, so she selects "Copy link for your admin" and sends the link to her Microsoft 365 administrator.

She has a thread to summarize and does not want to wait, so she selects "Continue without mailbox access". Claude is usable on the email she has open, while triage, search, and free/busy lookups stay off until the connection works.

**Claude stops partway through a request.** She had selected a different email while Claude was working. The remedy is to pin the Claude pane before sending a request, so she pins it and asks again.

Later her administrator replies that access is approved. To connect, Priya selects the warning button in the row with the + button at the message box. It offers "Connect" and "Copy link", and she chooses "Connect".